**I read that the next message to a stopped subagent always wipes out its scripts. True?**

"Always" overstates it. With async tools in Claude Managed Agents (beta), the next message to a subagent's thread ends scripts after every stop except the budget, and three conditions apply. The message has to arrive before the thread goes idle. A script that is waiting only on you stays open. And the rule doesn't cover an error that occurs as a thread starts to run again. The primary thread uses the same three conditions, but a message ends scripts there after just one kind of stop: an `exhausted` error (a `session.error` whose `retry_status` has type `exhausted`) that came from outside a model request.